The first version of a DLP scanner for claude.ai chats finds nothing to scan. It receives titles, dates, and owners, but no conversation text.

The Compliance API for Claude Enterprise organizations splits retrieval into two steps. List chats, `GET https://api.anthropic.com/v1/compliance/apps/chats`, pages through metadata only: `id`, `name`, `created_at`, `updated_at`, `deleted_at`, `href`, `model`, `organization_uuid`, `project_id`, `user`, and `tags`. Get chat messages then fetches one chat's content, attached files, and inline artifacts, which are structured documents Claude generates inside a chat.

The scanner needs a second call for each listed `id`, using a Compliance Access Key with `read:compliance_user_data`:

```bash
curl --fail-with-body -sS \
  "https://api.anthropic.com/v1/compliance/apps/chats/claude_chat_01H5CWunD7RpVJ5bHa8RCkja/messages" \
  -H "x-api-key: $ANTHROPIC_COMPLIANCE_ACCESS_KEY" \
  -H "anthropic-version: 2026-10-21"
```